A startup's clinical lead would rather adapt a finished list of entry requirements for an oral drug trial than compose one from nothing.

Section 5.1 of the NIH/FDA protocol template in the clinical-trial-protocol skill, from Anthropic's anthropics/healthcare repository, gives a nine-item example list to customize. It includes a signed and dated informed consent form, stated willingness to comply with all study procedures and be available for the duration of the study, ability to take oral medication and willingness to adhere to the regimen, and agreement to follow the Lifestyle Considerations in section 5.3 throughout the study. Angle brackets mark what the author must fill in, as in "Male or female, aged <specify range>", "diagnosed with <specify condition/disease>" and "<Specify laboratory test> results between <specify range>". The lead fills those in and edits or deletes items that do not fit.